To find the bad value behind a crashing pod in a stalled Helm rollout of a Claude Enterprise MCP tunnel, let the status pick the log. Plain `CrashLoopBackOff` calls for `kubectl -n mcp-tunnel logs <pod> -c tunnel-client --previous`, repeated with `-c mcp-proxy`. `Init:Error` and `Init:CrashLoopBackOff` call for `kubectl -n mcp-tunnel logs <pod> -c check`, where a certificate error sends you to the causes of `tls handshake failed`. With any other error, fix the named value and apply the change. These commands assume the install name `mcp-tunnel`.